# How to send a first request to Claude on Amazon Bedrock with Python

A first API request to Claude on Amazon Bedrock is built from three components. A Bedrock Runtime client connects to the service, a model ID specifies which model to run, and a user message holds the text that the model receives.

**Step 1: Set up AWS credentials.** The client signs every request with your AWS credentials, so this step comes before any code. Install the AWS CLI and run `aws configure`, or use another option from the AWS guide to CLI credentials. If you skip it, the first request stops with `NoCredentialsError`.

**Step 2: Install boto3.** This Python library provides the client. Run `pip install boto3`.

**Step 3: Create the client, choose the model and write the message.** The example below runs Claude Haiku 4.5.

```python
import boto3

client = boto3.client("bedrock-runtime", region_name="us-west-2")

model_id = "us.anthropic.claude-haiku-4-5-20251001-v1:0"

user_message = {
    "role": "user",
    "content": [
        {"text": "What's 1+1?"}
    ]
}
```

**Step 4: Call `converse`.** This method of the Bedrock Runtime client sends the request. It takes the model as `modelId` and a list of messages as `messages`.

```python
response = client.converse(
    modelId=model_id,
    messages=[user_message]
)
```

**Step 5: Read the answer.** The response carries a lot of metadata around the generated text, so you navigate down through its structure to reach the text alone.

```python
response["output"]["message"]["content"][0]["text"]
```

The path enters `output`, then `message`, then the `content` list, takes the first item at index 0, and reads its `text` value.